Agent Battle, Anthropic's Minecraft workshop on Claude Managed Agents, asks participants to export three environment variables. `ANTHROPIC_API_KEY` holds the API key and is optional if the environment has OAuth or workload-identity SDK auth. `PARTICIPANT` is a unique name. `MINECRAFT_EULA=accept` means the participant has read the Minecraft EULA and agrees to it. All of them must be exported before Claude Code is launched so that it inherits them.

```bash
export ANTHROPIC_API_KEY="sk-ant-..."
export PARTICIPANT="<your-unique-name>"
export MINECRAFT_EULA=accept
```